**Timeline: one turn of an async tools client, event by event**

A custom tool is a tool that your own program runs for an agent in Claude Managed Agents (beta, header `managed-agents-2026-04-01`). With async tools turned on for the session, the program can keep messaging the agent while a slow custom tool is still running. This timeline follows the tutorial's Python client, which talks to a `claude-opus-5-6` release agent that has one custom tool, `deploy`.

1. The client opens the event stream, then sends "Deploy main to staging."
2. An `agent.custom_tool_use` event named `deploy` arrives. That arrival is the cue to start the tool, and the client starts it on a background thread.
3. Without waiting for the thread, the client asks for a release note.
4. The tool succeeds or fails. Only then does the thread send a `user.custom_tool_result` event, with the call event's ID in `custom_tool_use_id` and with `is_error` set to match the outcome.

Steps 2 and 3 come from this branch of the event loop, where `deploy` runs the tool and reports its result and `send_message` sends a `user.message` event:

```python
case "agent.custom_tool_use" if event.name == "deploy":
    # Run the tool in the background
    threading.Thread(target=deploy, args=(event.id, event.input)).start()
    send_message("While that runs, draft the release note.")
```

The timeline has no fixed slot for the draft itself. The request goes out while the deploy is running, but the tutorial's stand-in for real deployment code sleeps for only 2 seconds, so step 4 can happen before the agent writes the note.

A failure still produces step 4, because a call stays open until it has a result. The client never checks a call's permission outcome, so use it only with tools on `always_allow`, the default for a custom tool created through the API.